**Q: Total beginner here. I don't even have a key for the Claude API yet. Will the Claude Academy course start too far ahead of me?**

Getting a key is one of the first lessons. The Claude Academy course "Building with the Claude API" begins with a module named "Accessing Claude with the API", and its first three lessons are Accessing the API, Getting an API key and Making a request. Five more lessons follow: Multi-Turn conversations, System prompts, Temperature, Response streaming and Structured data. That makes eight lessons, and the module finishes with "Quiz on accessing Claude with the API", which is listed at 6 minutes.